Before sending a Zoom integration down the MCP path, a developer should check that the client or agent on the other end supports MCP transports; Claude and VS Code are named as examples that do. The transport in question is Streamable HTTP/SSE, which is how Zoom's remote MCP server operates. This guidance comes from `zoom-general`, the cross-product reference skill of the partner-built Zoom plugin for Claude in the `anthropics/knowledge-work-plugins` repository.